**`message` and `interrupt` in a Claude Code PermissionRequest decision**

`message` and `interrupt` are fields of the `decision` object returned by a Claude Code `PermissionRequest` hook, which runs when Claude Code is about to ask for permission to use a tool. Both apply only when `behavior` is `"deny"`. The `message` field tells Claude why the permission was denied, and `interrupt`, when set to `true`, stops Claude.

```json
{
  "hookSpecificOutput": {
    "hookEventName": "PermissionRequest",
    "decision": {
      "behavior": "deny",
      "message": "Do not remove node_modules",
      "interrupt": true
    }
  }
}
```